**Frequently asked questions: how big can a computer use screenshot be?**

*Will the Claude API shrink an image that is too large?*
No. With the computer use toolset, `computer_toolset_20260801`, your application answers the `screenshot` and `zoom` member tools by returning an image inside a `tool_result` block. That image has to be within the model's image size limits when it arrives. An oversized one is rejected with a validation error.

*Can I declare my display's width and height so that the toolset handles sizing?*
The toolset accepts no display dimensions, so any resizing happens in your own code.

*What are the limits on newer models?*
Claude Opus 4.7 and later models belong to the high-resolution tier, and so does every model that supports `computer_toolset_20260801`. They allow a long edge of up to 2,576 pixels and a total of 4,784 visual tokens, counted as `⌈width / 28⌉ × ⌈height / 28⌉`. That corresponds to approximately 3.75 megapixels, but the visual-token count is the figure to size against, not a pixel total.

*And on older models?*
Models earlier than Claude Opus 4.7 have a lower ceiling: 1,568 pixels on the long edge and approximately 1.15 megapixels overall.

*Why is the capture from my Mac twice as wide and tall as the screen reports?*
A macOS Retina display has a device pixel ratio of 2, so the captured image has twice the resolution of the logical coordinates used for clicking. There are two fixes, and you choose one of them: downscale the screenshot by 2x before you send it, or halve the coordinates that Claude returns before you issue the click.